The Daloopa connector for Claude, which supplies financial fundamental data and KPIs with hyperlinks, lists three tools on its Claude marketplace page. Their names are:

- `discover_companies`
- `discover_company_series`
- `get_company_fundamentals`

Two of the names begin with `discover_` and the third begins with `get_`. The listing shows these three under the heading "Tools" and names no others.